At a nonprofit, knowledge manager Beatriz notices that artifacts colleagues share with the whole organization in Claude now get listed without anyone asking for it. She wants to know what was changed: the automatic listing itself, or the date it starts from.

The Claude Compliance API records those as two update types. She calls `GET /v1/compliance/activities` and inspects the `updates` array of `ClaudeOrganizationSettingsUpdated` activities. The boolean `artifact_listed_by_default_enabled` records a change to the setting that lists artifacts shared across the organization by default. Its companion, `artifact_listed_by_default_since`, records a change to the time from which those artifacts are listed by default.

```json
{
  "type": "artifact_listed_by_default_enabled",
  "previous_value": false,
  "current_value": true
}
```

The `artifact_listed_by_default_since` entry holds date-time strings instead, so she reads its values as timestamps.